**Q: Finance would rather have Claude Code on API-based billing. How do I set that up and get my developers added?**

Set up access through the Claude Console, which is the route for organizations that prefer API-based billing. You can use an existing Console account or create a new one. There are two ways to add users:

- **Bulk invite:** open the Console's Members page at platform.claude.com/settings/members and click **Invite to organization**.
- **SSO:** set up single sign-on for the organization.

When inviting users, you also assign each one either the **Claude Code** role or the **Developer** role. Invited developers then accept the invite, check the system requirements, install Claude Code, and log in with their Console account credentials.